**Carrying reasoning through a multi-step inventory task**

Suppose a small inventory assistant has to call several tools, reason in the gaps between those calls, and still have that reasoning when the next turn begins. Claude supports this design when thinking and tools are used together through the Claude API. The developer stores the thinking blocks from responses, whole signatures included, and resends them unmodified, bearing in mind that models differ in which past blocks they retain. The result is an agent that thinks across tool calls.